**Handling missing or null cost data in Python for Claude Code's status line**

Falling back to zero keeps a Python status line script working if a cost value is absent or null. Claude Code's status line is a bar at the bottom of the interface that shows what the script prints after it reads session JSON from stdin. The pattern `data.get('cost', {}).get('total_cost_usd', 0) or 0` supplies that fallback for the estimated cost, and the same pattern works for `total_duration_ms`. Both appear in the Python cost-tracking example, excerpted here with `model`, `mins` and `secs` computed in between:

```python
data = json.load(sys.stdin)
cost = data.get('cost', {}).get('total_cost_usd', 0) or 0
duration_ms = data.get('cost', {}).get('total_duration_ms', 0) or 0
print(f"[{model}] 💰 ${cost:.2f} | ⏱️ {mins}m {secs}s")
```